**Q: How many thinking tokens does each `effort` level give me? I'd like a number per level for my cost spreadsheet.**

No effort level comes with a guaranteed number. The `effort` parameter in the Claude API guides how deeply Claude thinks, and lowering it reduces overall thinking and token usage, but it doesn't promise any particular token count. Treat it as a way to push usage up or down rather than as a quota.

For a figure that can't be exceeded, use `max_tokens`. It is a hard cap on the request's total output, with thinking and response text counted together, so set it high enough to fit both. A response that reaches it ends with `stop_reason: "max_tokens"`.